Verity by Codacy is a plugin listed in the Claude marketplace, where it is described as "a pair programmer for coding agents." According to its listing, Verity works alongside the agent and looks for three kinds of problem: logic errors, intent gaps and security flaws. The listing says that it catches these before the code reaches Git and then hands the fix back.